A virtual camera in a Zoom meeting should cope with being stopped and started again, and its frames come from a separate thread that needs a signal. In the "Send Raw Data" guide of the Zoom plugin for the Windows Meeting SDK, each `onStartSend()` launches a fresh detached thread for `SendLoop()` after setting a boolean member to true, and `onStopSend()` sets it to false to tell that thread to quit. The member is named `running_`.

```cpp
void onStopSend() override {
    running_ = false;
}
```